Choosing a prompt cache duration on the Claude API starts with counting how often a turn follows a gap long enough for a 5-minute entry to expire. In Anthropic's 20-issue triage measurement, the 1-hour entry's higher write price was offset once roughly 3 turns in 100 followed such a gap. Claude Sonnet 5.5 reached that point at about 3.1% of turns, Claude Opus 5.5 at 3.1% to 3.2%, and Claude Sonnet 5 at about 3.3%. This share is the cache duration break-even.